Did the backup model actually run fast? Read `usage.speed`, which is the one resolved setting that a Claude API response exposes after a retry. It can show standard speed when the request asked for `speed: "fast"` and the backup lacks fast mode, a downgrade that both server-side fallback betas make without an error. Asking for fast mode on that model's own entry is different, because an invalid value on a supported field of a `fallbacks` entry is a 400 error.